To let everyone at the company write code, including people outside engineering, Pendo provides a virtual desktop through which employees work inside Claude Code. Chief AI Officer Zain Lakhani explained that the engineering team is fully on board, saying "All of our engineers are on Claude Code," and added that adoption at the product analytics company reaches well past that group. The virtual desktop is the means by which everyone at Pendo codes in Claude Code.